**Q: Building a dashboard of security-setting changes from the Compliance API. What are the types for IP rules, magic link second factor, Purview labels and device revocation?**

Filter `GET /v1/compliance/activities` with these `activity_types[]` values:

- IP restrictions: `org_ip_restriction_created`, `org_ip_restriction_updated` and `org_ip_restriction_deleted`.
- Magic link: `org_magic_link_second_factor_toggled`, logged when the organization's magic link second factor is toggled.
- Microsoft Purview: `org_purview_sensitivity_label_updated`, logged when a sensitivity label is added to or removed from the organization's list of blocked labels. One type covers both directions.
- Devices: `org_user_trusted_devices_revoked`, logged when an organization admin revokes a member's trusted devices and signs that member out of all active sessions.

Results are paginated, so keep requesting pages until `has_more` is `false`.